Files an agent wrote to `/workspace` survive its container's exit in Anthropic's claude-quickstarts self-hosted Docker demo. When an idle session gets a follow-up message through `ant beta:sessions:events send`, a fresh container takes over and finds the directory as before. Persistence comes from storing `/workspace` on one Docker volume per session, named `shs-ws-<session_id>`. Once a session is dead, the user deletes its volume with `docker volume rm`.